**Adding a member's skill or plugin for everyone: the Owner's role**

An Owner on a Claude Team or Enterprise plan can take a skill or plugin that one member made and add it for everyone in the organization. A skill can hold a saved analysis pipeline, and a plugin bundles several skills with the connectors they use. The Owner's step comes second: the member has to publish the skill or plugin first, and only after that can the Owner give it to the whole organization.